Invoices on a sales-assisted Claude Enterprise plan aren't charged automatically to a saved card by default. Each one is emailed to the organization's billing contact with a secure payment link, and this covers the seat invoice as well as every monthly usage invoice. The payment terms are shown on the invoice. An organization that wants future invoices charged to a card automatically arranges that through its Anthropic account manager.